React, Vue, Angular, Next.js, Nuxt and Svelte are among the frameworks in which a project can get setup guidance for CKEditor 5, a rich-text editor. A project written in vanilla JavaScript, without any framework, is covered as well. This range of coverage is claimed in the claude.com marketplace listing of the CKEditor plugin for Claude.